Halfway through a long Claude Code session, a data engineer notices that behavior has shifted. It turns out `.claude/settings.json` changed when she pulled a colleague's commit. She would like to know when that happens, and sometimes to stop the new settings from loading mid-session.

Claude Code's `ConfigChange` hook event fits. A hook is a handler, such as a shell command, that Claude Code runs automatically at a set point, and `ConfigChange` fires when a configuration file changes during a session. Her handler can record the change for an audit trail. It can also block the reload that follows, either by exiting with code 2 or by returning `"decision": "block"`.

One source is exempt from blocking. Changes reported as `policy_settings`, meaning managed settings files on the machine, can be logged but always take effect.